**Q: Mac user here. My local dev server can't bind its port when Claude Code runs it in the sandbox. Which setting should I be looking at?**

Look at `sandbox.network.allowLocalBinding`. Claude Code 2.1.281 improved its sandbox guidance on macOS for this situation: when a local dev server can't bind a port, Claude now points to the `sandbox.network.allowLocalBinding` setting. The improvement is to the guidance, and it is specific to macOS. On Claude Code 2.1.281, Claude names that setting when the port-binding problem comes up in a sandboxed session.